**We merged a Claude Approvals policy file into our GitHub repo last week, and since then Claude's automatic reviews have vanished from our pull requests. Did we break something?**

Probably nothing is broken, since this is normal behavior. Those automatic reviews come from Code Review, a separate Claude Ship agent. With Claude Approvals (public beta, Team and Enterprise plans), they normally stop on a pull request when each changed file is under a directory that has a policy file, such as `.claude/approvals.yml`. This holds whether the policy is enforced or in observe mode.

The exception is a rule for those files that names the `claude/code_review` classifier. Check whether the rules matching the changed files list it. If they don't, adding `advisory: [claude/code_review]` to such a rule keeps the automatic reviews.